A data engineer starts a very long migration job with an agent and leaves for the evening. By morning the server has let go of the sandbox that was doing the work, although nobody on the team stopped it.

One explanation is token expiry. In Claude Managed Agents self-hosted sandboxes on Kubernetes, installed with the `cma-sandboxes` Helm chart, each session runs in its own gVisor pod, and sandboxes are handed session tokens. A session token has a limited life. When it expires while a sandbox is still running the session, the server drops that sandbox. This is a known gap of the recipe, so she should not plan on one sandbox carrying a session indefinitely. After the drop, the session's next message queues new work.